**Q: If I ask the policy monitor about a new AI idea and my description is fuzzy, it'll put me through a long questionnaire, won't it?**

No. For a vague description, the `policy-monitor` skill of the ai-governance-legal plugin (anthropics/claude-for-legal) tells Claude to ask one clarifying question, because direct query mode should be fast. That mode starts when you describe a proposed practice:

```
/ai-governance-legal:policy-monitor "We want to use AI to automatically flag expense reports for review"
```

Claude is told to extract the AI system introduced, what it does (assistive, automated decisions, content generation), whom it affects, the vendor or model, whether there is human review, whether affected parties are told AI is involved, and any unexpected data flowing to a vendor.